After a round of renaming on GitHub, an open-source foundation's access report lists projects under names that no longer exist, and a few entries can't be matched at all. The report tracks which codebases Claude may write to from Slack.

The fix is to key on IDs. Claude Tag (beta API, Claude Enterprise organizations only) records `ccr_agent_proxy_profile_updated` in the Activity Feed when a Bundle's repositories change. Its `github_access_changes` field has one item for every GitHub organization whose access changed. Within an item, `repos_added` and `repos_removed` carry the names of repositories that gained or lost write access, while `repo_ids_added` and `repo_ids_removed` carry their GitHub IDs.

Names can be out of date, so join on the ID fields. Check `repos_truncated` as well: `true` means a long list of write access changes was cut and the item is partial.